**Q: I came across a plugin called Domain Driven Design for Claude. Is that something Anthropic built itself? I saw Anthropic's name on it.**

No, the credited maker is someone else. Domain Driven Design is a plugin listed in the Claude marketplace on claude.com, and its listing says it is "Made by Lex from SigmaStudioz". Anthropic's name appears because the listing carries the label "Anthropic verified". That label and the maker credit are two separate items on the page: the plugin is marked as verified by Anthropic, while Lex from SigmaStudioz is named as the person who made it. The listing's address is https://claude.com/marketplace/plugins/domain-driven-design.